A graduate student inherits an older lab server and asks whether its workflow software and Java runtime are recent enough for a sequencing analysis. The environment check in the nextflow-development skill, part of Anthropic's Bio-Research plugin in the knowledge-work-plugins repository, expects Nextflow 23.04 or later and Java 11 or later before running nf-core pipelines. Each shortfall has a listed fix. If Nextflow is not installed:

```bash
curl -s https://get.nextflow.io | bash && mv nextflow ~/bin/
```

If Nextflow is present but below version 23.04:

```bash
nextflow self-update
```

If Java is missing or below version 11:

```bash
sudo apt install openjdk-11-jdk
```

These fixes matter because the pipeline will fail without a passing environment. The check itself is `python scripts/check_environment.py`, and the skill tells Claude not to proceed until all of its checks pass.